The initiating-coverage skill, a five-task equity research workflow in Anthropic's financial-services GitHub repository, recommends organizing files in a project folder with one subfolder per task. The charts subfolder holds 25–35 files, of which `chart_01.png` is an example, and `[Company]` stands for the company being covered:

```
ProjectFolder/Task1_Research/[Company]_Research_Document.md
ProjectFolder/Task2_Model/[Company]_Financial_Model.xlsx
ProjectFolder/Task3_Valuation/[Company]_Valuation_Analysis.pdf
ProjectFolder/Task4_Charts/chart_01.png
ProjectFolder/Task5_Report/[Company]_Initiation_Report.docx
```